**Our Enterprise org is one where Claude Tag applies `availableModels`. How strict is it in channels versus DMs?**

The two behave differently. Channel sessions run as the agent identity you provisioned, and they run without your Claude Code server-managed settings. If someone in a channel asks for a model outside the allowlist, Claude may decline the switch, but that check doesn't always run, so treat it as incomplete enforcement.

One-to-one direct messages take another path. When the member's linked Claude account belongs to your organization, Claude runs on that member's own account, and that account receives your `availableModels` allowlist.